**What happens to workflow progress when a cloud VM is reclaimed**

Losing the virtual machine behind a session does not erase the completed work of a dynamic workflow, the Claude-written script that coordinates many subagents. After reopening the session and asking Claude for a relaunch, finished agents hand back what they saved. This works because Claude Code additionally saves the run's results alongside the conversation history, which outlasts VM reclamation. The behavior belongs to Claude Code cloud sessions.